Payhawk's spend management plugin for Claude lists more than its expense, approval and card tools. Its page in the Claude marketplace also names the following twelve tools:

```
budgets
get_fund_account
get_fx_rate
get_invoice_inbox
get_merchant
execute_payql_query_async
get_payql_catalog
draft_playbook
get_playbook
dispatch_widget_action
get_job_status
get_agent_job_status
```

They appear in the same tool list as names such as `create_expense` and `get_card`.